**I've got an idle Claude Managed Agents session in Python. How do I hand it a graded task and get it moving?**

Send one `user.define_outcome` event, which defines an outcome (beta): a description of the end result plus a rubric that a grader scores the work against. Here `client` is an `Anthropic()` instance and `session` is your existing session:

```python
RUBRIC = """# DCF Model Rubric
- Projects revenue for at least 5 years forward
"""

client.beta.sessions.events.send(
    session_id=session.id,
    events=[
        {
            "type": "user.define_outcome",
            "description": "Build a DCF model for Costco in .xlsx",
            "rubric": {"type": "text", "content": RUBRIC},
            "max_iterations": 5,
        }
    ],
)
```

The agent begins working as soon as the event is received, so no additional user message event is required. The `max_iterations` field is optional, with a default of 3 and a maximum of 20.